A hiking guide that grades each trail as easy, moderate or hard needs a closed list of grades, whereas a plain `String` field leaves the wording open. In a Ruby model for Claude's structured outputs (replies that conform to a JSON schema), the closed list is an enum field:

```ruby
class Trail < Anthropic::BaseModel
  required :name, String
  required :grade, Anthropic::EnumOf[:easy, :moderate, :hard]
end
```

The type that the Claude Ruby SDK provides for this is `Anthropic::EnumOf`, with each allowed value placed between its brackets.